`spiffe` (installed with `pip install spiffe`) and `anthropic` are the two Python packages behind the token provider pattern for Idira Secure Workload Access (SWA). `JwtSource` fetches the JWT-SVID identity token from the SWA Agent at `SPIFFE_ENDPOINT_SOCKET`, and `WorkloadIdentityCredentials` hands the fetching function to the Anthropic Python SDK client.

```python
import os
import anthropic
from anthropic import WorkloadIdentityCredentials
from spiffe import JwtSource

AUDIENCE = "https://api.anthropic.com"
jwt_source = JwtSource()

def fetch_jwt_svid() -> str:
    return jwt_source.fetch_svid(audience={AUDIENCE}).token

client = anthropic.Anthropic(
    credentials=WorkloadIdentityCredentials(
        identity_token_provider=fetch_jwt_svid,
        federation_rule_id=os.environ["ANTHROPIC_FEDERATION_RULE_ID"],
        organization_id=os.environ["ANTHROPIC_ORGANIZATION_ID"],
        service_account_id=os.environ["ANTHROPIC_SERVICE_ACCOUNT_ID"],
        workspace_id=os.environ.get("ANTHROPIC_WORKSPACE_ID"),
    ),
)
```